**Q: I wanted "claude" in my skill's name and some XML-style tags in the header, and a teammate said neither is allowed. Why would that be?**

Your teammate is right. Anthropic's "The Complete Guide to Building Skills for Claude" forbids two things in a skill's YAML frontmatter, the header that holds fields such as `name` and `description`. One is XML angle brackets (< >). The other is a skill name containing "claude" or "anthropic", since those words are reserved. The guide lists these as security restrictions: frontmatter appears in Claude's system prompt, so malicious content placed there could inject instructions.